A TypeScript backend for a recipe recommendation site uses `@anthropic-ai/bedrock-sdk` alongside the main Claude SDK. Its maintainer updates the project's license list, changes the row for `@anthropic-ai/sdk` 1.0.0 to Apache 2.0, and is unsure which version moves the Bedrock package off MIT.

Each Claude TypeScript platform package switches from the MIT License to the Apache License, Version 2.0, in its own 1.0.0 release. The packages are `@anthropic-ai/bedrock-sdk`, `@anthropic-ai/vertex-sdk`, `@anthropic-ai/foundry-sdk`, `@anthropic-ai/aws-sdk`, and `@anthropic-ai/google-cloud-sdk`. The Bedrock row changes when that package reaches 1.0.0.

During the migration to Claude API version `2026-10-21`, the two upgrades belong together anyway: v1 of a platform package needs v1 of `@anthropic-ai/sdk`, and earlier versions need one below 1. The license change itself needs no code edits.